**Q: I'm a developer in our Claude Console organization and want to script some org-wide management. Can I create the key for that myself, or reuse the one my app calls Claude with?**

Those are two different kinds of key. The one your app uses is a Developer API key, and its job is calling Claude in one workspace or several (workspaces being the divisions of the organization where requests run).

Managing the whole organization is the job of a Console Admin API key, and only admins can create one. With the developer organization role, you can't create it yourself, so an admin has to do it.